**Two tools in our suite take open requests: one helps with programming, and one is an ask-anything helper for real estate agents. How would Claude Platform label them?**

Both match typical promptable offerings. Claude Platform separates promptable from non-promptable offerings by what end customers can do. In a coding assistant, they describe any feature, fix, or script and receive code and explanations. In a general-purpose assistant, they ask anything and receive Claude's answers as written. That second category explicitly includes an assistant built for one profession, so aiming yours at real estate agents doesn't change the label. If either tool works differently from these typical versions, classify it by what its end customers can do.